**Questions and answers about file formats in the Claude Files API**

*Which content block does an uploaded file go in?*
The Files API stores a file once and returns an ID, which Messages API requests then cite as `file_id`. The format of the file picks the block. A `document` block takes PDFs (`application/pdf`) and plain text (`text/plain`). An `image` block takes pictures. Datasets and other files, whose MIME types vary, go in a `container_upload` block for data analysis and visualization.

*Can I reference a WebP screenshot?*
Yes. Four image MIME types are accepted: `image/jpeg`, `image/png`, `image/gif` and `image/webp`. Images are supported on all current Claude models. For image analysis and visual tasks, the block names a `source` of type `file`:

```json
{
  "type": "image",
  "source": {
    "type": "file",
    "file_id": "file_011CPMxVD3fHLUhvTqtsQA5w"
  }
}
```

*My README is Markdown. Must I upload it?*
No. A .md file, like a .csv file, already consists of plain text, so two routes are open. Read it and place its contents directly in the message as text, or upload it through the Files API and declare the content type explicitly as `text/plain`. In Python, the upload route looks like this:

```python
uploaded = client.files.upload(
    file=("README.md", open("README.md", "rb"), "text/plain"),
)
```

*What about a Word file full of diagrams?*
The `document` block doesn't support .docx. When a .docx contains images, convert it to PDF first and use Claude's PDF support, which has image parsing built in. The PDF route also makes citations from the document possible. Check that your model supports PDFs, since a `file_id` reference works on the models that support the given file type.